A portfolio manager has inherited a half-finished coverage project from a colleague and cannot tell whether the spreadsheet left behind is enough to begin valuing the company.

Task 3 (Valuation Analysis) of the initiating-coverage skill, in Anthropic's anthropics/financial-services repository, opens with an input verification that settles this. Three checks come first: Task 2 (Financial Modeling) is complete so the model exists, the model's file path or location is known, and the projected financials can be accessed from it.

The model must then supply five things:

- projected free cash flow (FCF) for 5 years
- revenue projections
- EBITDA projections
- terminal year metrics
- balance sheet data: debt, cash and shares

If the inherited spreadsheet lacked a share count, for example, verification would fail. The instruction in that case is to stop and complete Task 2 before proceeding with the valuation.